**How to Draft a Board Consent Without a Consents Repository**

The `/written-consent` skill in Anthropic's corporate-legal plugin (claude-for-legal repository) normally searches a repository of a company's prior consents for the closest precedent. Where no repository is connected, the skill directs Claude to rely on seed consents, which are sample consents from the company that show its format. The path runs as follows.

1. **Extract the format from the seeds.** Claude is told to take it from the seed consents in `~/.claude/plugins/config/claude-for-legal/corporate-legal/CLAUDE.md`.

2. **Tell the user what is missing.** Precedent search is unavailable, so the draft follows house format without substantive precedent matching. The skill's wording is: "No consents repository is connected, so I'm working from your seed documents for format. For this action type specifically, you may want to check whether you have a prior consent to use as a substantive starting point."

3. **Bend the template to the seeds.** Step 3 of the skill offers a standard structure for a unanimous written consent of a board or committee, but the house format governs. The instruction is to adapt that structure until it matches the seed format exactly, just as it would match a precedent.

4. **Copy the resolution wording.** Companies differ on whether they write "RESOLVED, THAT", "BE IT RESOLVED" or simply "RESOLVED". Claude is to use whichever form the seed documents use and keep it throughout, without switching formats inside one consent.

This path depends on having at least one seed. With neither a repository nor a seed consent, the skill stops before drafting. It waits until the user either provides a prior consent or explicitly asks for a draft from a generic template.